Filling an offer with candidate details taken from the application, and then updating the offer's status in the pipeline, are steps that Anthropic's `human-resources` plugin ties to a connected applicant tracking system (ATS). The plugin marks that connector with the placeholder `~~ATS`. The skill that tells Claude to carry out those two steps, on the condition that an ATS is connected, is `/draft-offer`.